# Putting a Google Cloud Storage bucket to work in an EFS workspace

Enterprise Frontier Safeguards (EFS), a beta feature of Claude Platform, can keep a workspace's Sealed Safety Data in a bucket in the customer's own cloud account. This arrangement is called customer-owned storage. For a Google Cloud Storage bucket, two stages come in order. The bucket first has to pass its setup test in the Claude Console, or be activated through the Admin API. After that, it is selected (Console) or attached (API) one workspace at a time, for every workspace meant to use it.

The first use of a bucket is a commitment. When a workspace is saved or created in the Console with the bucket selected, or when an Admin API attach request first succeeds, the storage destination becomes undeletable. The API calls that destination an External Storage, which is Anthropic's record of the bucket. From the same moment, the bucket is closed to every other Anthropic organization for customer-owned storage. For that reason, a Console user checks beforehand that the current organization is the one whose workspaces will use the bucket, and an API user checks the same thing about the key or token.

EFS also shifts a responsibility. Anthropic Human Review is always off under EFS, which leaves the review of Safety Cases to the customer's own team.

Scale needs a conversation in advance. Anthropic caps how many buckets and how many workspaces can take part, and exceeding either cap produces no error in the Claude Console: data simply does not reach the bucket. An organization that wants a second bucket or many workspaces should talk to its Anthropic account team before selecting or attaching the bucket.